When `already_registered` is the `check` of the only object in `failed_checks`, activating Amazon S3 External Storage (customer-owned storage, Enterprise Frontier Safeguards beta) through the Admin API has hit a prior use. Either another Anthropic organization, possibly a deleted one, used part of this setup, or a different AWS account holds the bucket name. If another organization used your AWS account, keep the account, confirm you deployed the setup file for this bucket, and activate again. If that fails, or no other organization used the account, register a new bucket name with its own key and roles. Report an identical failure there to your Anthropic account team.